The supervisor, which manages the processes of Claude Code background sessions, gained a recovery step in v2.1.200. When a person opened a session that had stopped responding, the supervisor restarted its process. The session then continued the interrupted response from where it left off. Background sessions are listed and opened in agent view, the research-preview screen launched with `claude agents`.